Claude Desktop's Code tab, when it runs on Anthropic's API, ignores some model ids in a user's own settings. Claude Code 2.1.332 (November 25, 2026) changed it to ignore default, side-request, alias and subagent model ids that don't start with `claude`. The rule applies when those ids sit in the user's own settings beside a gateway address.